**Troubleshooting: Claude's boxes or clicks land in the wrong place**

These entries cover the Claude API on both image tiers: high-resolution (Claude 4.7 and later models) and standard (all other models).

**Small images line up, large ones drift.** Returned coordinates are pixels in the image Claude processed, measured from the top left. An image within the model's limits is not resized, so it matches directly. A larger one was downscaled first, and its coordinates describe the smaller version until you convert them. To confirm a hidden resize, add this field to the image block:

```json
"transformations": {"oversized_image": "error"}
```

An image that would have been resized now produces a 400 response naming the size that fits.

**A screenshot is refused during computer or browser use.** Under `computer_toolset_20260801` and `browser_toolset_20260801`, an over-limit screenshot sent back as a `tool_result` is rejected instead of resized. Code written for an earlier computer tool version may never have hit this, because those versions downscale the screenshot. Resize it before returning it, and scale the resulting coordinates back up to the screen.

**Positions are poor and the prompt asks for values from 0 to 1000.** Normalized coordinates are a weak format for Claude. Change the prompt to request absolute pixel coordinates and normalize afterward in code.

**Boxes on a PDF page can't be placed accurately.** The server rasterizes PDF pages at sizes you don't choose, so no reliable mapping back exists. Convert each page to an image on your side and send those images, whose dimensions you know.